**`.output_config()` in the Rust request builder chain**

`.output_config()` is the step of `MessageCreateParams::builder()` that turns on structured outputs in the Claude Rust SDK, so that the reply follows a JSON schema. It takes `OutputConfig::new().format(format)`, where `format` is a `JsonOutputFormat` holding the raw schema. The other steps set the model, the token limit and the messages, and `.build()` finishes the parameters.

```rust
let question = MessageParam::user(prompt);
let params = MessageCreateParams::builder()
    .model(Model::ClaudeOpus5_6)
    .max_tokens(1024)
    .messages([question])
    .output_config(OutputConfig::new().format(format))
    .build();
```